**The "Add a comment" box in Claude Slides and Claude Design**

The "Add a comment" box is where you type a new comment on a deck or a design. It opens in comment mode, which the "Comment" button in the artifact panel's header turns on. Press Tab to move to the next thing that accepts a comment, then press Return (Enter on Windows). The box appears with focus already inside it, so you can start typing. In a deck, Tab visits the slide and then each object on it. In a design, it visits each artboard.